**Help desk ticket: "Claude is off in our vendor channel, so why is it listed?"**

**Requester:** We manage Claude Tag through the Claude Tag API and have read-only mode on. A channel that we share with our design vendor now shows in the API's channel list with the guest policy `restrict`. Claude is supposed to be off there. Did someone get around the mode?

**Support:** Nothing needed to be bypassed. For background, the API is in beta for Claude Enterprise organizations, and read-only mode refuses certain manual changes in claude.ai and Slack. For creating channels, the refused route is setting one up in claude.ai's administrative settings. Three allowed actions can still set a channel up as a side effect: using Claude there for the first time, saving an allowed setting on it, and adding Claude to it in Slack.

**Requester:** I thought adding Claude does nothing where it's off.

**Support:** That holds for ordinary channels. Yours is a Slack Connect channel, meaning one shared with another organization. Adding Claude can set up such a channel even where Claude is off, if Claude can't confirm that a full member of your organization added it. The channel then stores `restrict` as its guest policy, which matches what you see.

**Requester:** A second new channel is internal, and nobody added or used Claude in it.

**Support:** Check whether someone saved a setting there. Claude Tag settings that the API doesn't manage stay open to an organization owner and to other people who can save them on a channel. `reply_mode` remains editable too. Saving either kind of allowed setting can put the channel in the list.